**How many concurrent sessions fit on one host**

Start with a measurement: take a session typical of your workload, let it reach the length you are targeting while using tools as heavily as you expect, and note the peak RSS (resident set size). That peak is the per-session RAM ceiling. Since the Claude Agent SDK gives every session a separate subprocess, memory bounds concurrency on a host. Subtracting overhead from the host's RAM and dividing by the ceiling gives the figure known as agents per host:

```text
agents per host = (host RAM - overhead) / (per-session RAM ceiling)
```